**We're on Claude Enterprise, and I see one retention period for chats and another for all data. My assumption is that Cowork scheduled task runs always go by the chat one. Have I got that right?**

Only partly. The chat retention period applies unless your organization's retention period for all data is shorter, in which case the shorter all-data period decides when a covered run is deleted. An organization that keeps chats longer than its all-data period would therefore see covered Claude Cowork scheduled task runs deleted on the all-data schedule. If the all-data period isn't shorter, the chat period governs. Anthropic described this rule in its December 8, 2026 changelog entry, which extended custom data retention on Enterprise plans to most Cowork scheduled task runs.